**What does a minimal cURL request for members' saved Claude instructions look like, and what comes back?**

Call the Compliance API user preferences endpoint (beta, Claude Enterprise only) with a Compliance Access Key that has `read:compliance_user_data`. Replace `{org_uuid}` with the organization's UUID:

```bash
curl --fail-with-body -sS \
  "https://api.anthropic.com/v1/compliance/organizations/{org_uuid}/user_preferences" \
  -H "x-api-key: $ANTHROPIC_COMPLIANCE_ACCESS_KEY" \
  -H "anthropic-version: 2026-10-21"
```

Each item in `data` has a `user` object with `id` and `email_address`, followed by `conversation_preferences` (claude.ai's **Instructions for Claude**) and `cowork_global_instructions` (Cowork's **Global instructions**):

```json
{
  "data": [
    {
      "user": {
        "id": "user_01WxYzAbCdEfGhJkMnPqRsTu",
        "email_address": "priya@example.com"
      },
      "conversation_preferences": "Keep answers brief and cite sources.",
      "cowork_global_instructions": null
    }
  ],
  "has_more": false,
  "next_page": null
}
```